**I have a connector listed in the Claude directory. Is there any way to see how it's actually doing?**

Yes. On June 8, 2026, Anthropic announced in the Claude changelog a dashboard for published connectors, released as a public beta. If you publish a connector in the Claude connector directory, you get a dashboard that shows how that connector performs across Claude products. It covers adoption, errors and latency, so you can see both how much the connector is used and how well it runs. To open the dashboard, you need Admin or Owner access on a Team or Enterprise plan, or access that an Enterprise Owner has delegated to you with a custom role.